Sending a request, executing the function Claude asked for, then building a `tool_result` and sending it back: on Claude Platform, client tools (those that run in the developer's application) call for this sequence. A developer can code it by hand or leave it to the SDK, which executes the tools and returns their output to Claude with no hand-written round trip. The SDK feature that does so is the tool runner.